A former member's course record still sits in your database, or a renamed course still shows its old title, although the sync of Claude Academy enrollments from the Admin API ran without trouble. For a Claude Enterprise organization (HIPAA readiness not enabled), both can result from incremental filtering. Nothing signals that an enrollment is gone after a member's departure or a deletion of their Claude Academy data. A member's return, a new email address or a new course title might not bring the enrollment back either. These are limits of the `updated_at_gte` filter.